**Handover memo: Claude traffic that our Anthropic IP rules don't govern**

To the incoming network owner: our firewall carries rules for Anthropic's fixed IP addresses, which won't change without notice. Three flows fall partly or wholly outside those rules.

**The analytics service on Claude Platform on AWS.** Its API requests never target Anthropic's inbound addresses (the ones a network connects to when reaching Anthropic directly). They go to this endpoint, where `{region}` stands for the workspace's AWS region:

```text
aws-external-anthropic.{region}.api.aws
```

That name resolves into AWS IP address ranges. In the other direction, OpenTelemetry trace deliveries and some calls on this platform reach us from unlisted addresses. Don't copy one out of a log and treat it as permanent, because it can change. Some other clouds and regions also produce calls from unlisted, changeable addresses.

**The support tool on Claude Models on Google Cloud (Anthropic managed).** You'll see it connecting to `claude.googleapis.com`. This is expected: the host is Google Cloud's gateway, and it forwards each request to Anthropic. If these requests are blocked, editing the rules for Anthropic's inbound ranges won't help, since those ranges don't apply.

**Visits from Claude's hosted browser.** Its addresses appear under `Claude-Agent` at claude.com/.well-known/sail. That list can change over time, so read the current version instead of relying on a saved copy.